The Data Note of the `/pre-meeting` template in Anthropic's Claude for Financial Advisors plugin records where the prep document's data came from. "Sources and as-of" lists each system read, the as-of date that system states and any source link its read returned. "Analytics subject" gives the name and date of the saved portfolio the analytics ran on, or "built from today's holdings", and is omitted when no analytics ran. "Fee basis" appears only when a read carrying the analytics platform's own advisory-fee assumption is included; it states that assumption and how it differs from the reported performance.